# Five terms for tab tracking in the browser use tool

The browser use tool (`browser_toolset_20260801`) is a client toolset of the Claude API: Claude asks for browser actions, and the application carries them out in a browser it runs. These terms describe how tabs are tracked.

**`browser_state` block.** A content block inside a `tool_result` in which the application reports its tabs. The application is the source of truth for which tabs exist. Claude never receives the block. The API renders `tabs`, plus any download entries in `state_changes`, into text, and that text is what Claude reads.

**`tab_id`.** The string by which Claude addresses a tab. The application assigns it. Any stable, non-empty string qualifies, such as the page identifier from an automation library or a value from a counter. It may not be given to another tab while an earlier result still lists a tab with that identifier as open.

**`tabs`.** The full inventory of tabs open after the call, each described by `tab_id`, `title` and `url`. It is never a delta. The array may be empty, and whenever it has entries, exactly one carries `"active": true`.

**`state_changes`.** The side effects of the call. Each tab that the call opened and that is still open when the call completes gets an entry such as `{"type": "tab_opened", "tab_id": "tab-3"}`, and the same `tab_id` has to appear in `tabs`. Download events are reported here too.

**Limits.** A block lists at most 100 tabs and 200 state changes. A `tab_id`, `title` or `url` may run to 4,096 characters and may not contain control characters (newlines included) or Unicode line or paragraph separators. The API enforces these checks as a minimum. They are not a defense against hostile page content.